**Q: My Enterprise Admin API key lists claude.ai members fine with `read:members`. Is that enough to withdraw an invite too?**

No. Withdrawing an invite is a `DELETE` request, and for Claude Enterprise member and invite endpoints the required scope follows the HTTP method:

- `GET` requests need `read:members`.
- `POST` and `DELETE` requests need `write:members`.

With `read:members` you can list members, look one up, and track invites. The custom-role endpoints also accept that scope, so the same key can read custom roles and their permissions. Sending or withdrawing an invite, changing a role and removing a member all call for `write:members`.

One case needs more: assigning the `managed` role, whose permissions come from the custom roles attached to a member's groups, requires `write:rbac_groups` in addition to `write:members`.